The 1M token context window beta for Claude Sonnet 4.5 and Claude Sonnet 4 was given a retirement date of April 30, 2026 in an announcement on March 30, 2026. After that date the `context-1m-2025-08-07` beta header would have no effect on those two models, and Claude API requests exceeding the standard 200k-token context window would return an error. Developers who still needed 1M tokens were directed to Claude Sonnet 4.6 or Claude Opus 4.6, which supported the full window at standard pricing with no beta header.